Someone who launches Claude Code with NVDA or VoiceOver already running still gets the visual interface, with boxes and animations, because nothing activates the plain-text version automatically. The user has to request it. A lasting way is this entry in the user settings file; project settings can't enable it:

```json
{
  "axScreenReader": true
}
```

For a single session, `claude --ax-screen-reader` works, and for one shell, setting `CLAUDE_AX_SCREEN_READER` to `1` does. In PowerShell that is `$env:CLAUDE_AX_SCREEN_READER = "1"`. The feature that all three choices activate is called screen reader mode.